**Preventing a wasted overnight run in Claude Code**

Start a task before bed, and no one is around to supply context that Claude lacks, so you may learn the next morning that the whole night's work rested on a mistaken assumption. Two questions about the specific task reduce that risk in Claude Code. First, does the run know when it's finished? Give it a failing test to make pass, a spec file, or a goal condition. Second, can it verify what it produced? A review step, the test suite, or a `Stop` hook serves that purpose.